# What keeps running inside a sandbox after a pause

Pausing an agent on a self-hosted Claude Managed Agents server interrupts its running sessions and blocks new work. The `paused` status, however, reflects only what the server has recorded about the agent's own sessions. Activity in and around a sandbox, the container or pod where tool commands run, follows its own timeline.

**Commands.** The sandbox images shipped with the release usually end a running command at once, or within about 30 seconds when the worker still responds. Other workers can run such commands to completion. During the `pausing` phase, any worker can begin a queued command or file write, including one that the session history lists as interrupted. The history is therefore not proof: stop the sandbox and check whether the last tool calls took effect.

**Background processes.** A process left in the background runs until the session's container or pod ends. Where a worker runs outside a container or pod, such processes can outlive the worker itself. Stopping the sandbox is the remedy.

**Network access.** Git transfers that pass through the server end within about 10 seconds. The egress gateway takes longer: it can send credentials for 1 minute and hold connections for 2 minutes. Both end sooner if you stop the sandbox.

**Memory stores.** The longest of these timed windows belongs to the worker's token, which can write to memory stores for up to an hour, even once the agent shows `paused`. Closing this gap takes all the steps for stopping the sandbox, followed by an audit of memory changes.

A pause can't stop a compromised sandbox, so an operator should check which containers or pods still run after the status changes.